Handheld scanners in a warehouse run a stock-lookup assistant on `claude-sonnet-5-6`, and the Wi-Fi drops often. When a request is refused, the app retries on another model with the discount code from the refusal, then marks that code as spent even if the connection died midway.

That code is the token of fallback credit, a Claude API beta (`fallback-credit-2026-07-01`) that avoids paying to cache the conversation twice. Marking it spent is unnecessary: any number of redemptions is allowed until 5 minutes after the refusal. The app should record the refusal time and keep resending `fallback_credit_token` inside that window. Past it, the retry gets a 400 error or the reason `expired`, and nothing can redeem the token. The exception is a token from a message thread, which is good for 1 use.